**Batch job launching hundreds of Managed Agents sessions: can I cut the request count?**

*Each task currently costs me a create call plus a send-events call.*

You can fold the two into one. On July 22, 2026, Claude Managed Agents added `initial_events` to session creation:

```
POST /v1/sessions
```

Put the events that you would have sent afterward into that list. When the list is non-empty, the agent loop starts during the create call, and the follow-up send-events request is no longer needed to begin work. The list takes two event types, `user.message` and `user.define_outcome`, and holds up to 50 events. The immediate start depends on the list having at least one event in it, so check that your job never submits it empty by accident.